`ThinkingConfigAdaptiveParam` and `ThinkingConfigParamUnion` are the two Go types behind adaptive thinking, the Claude API mode where Claude decides when and how much to reason. Both come from `anthropic-sdk-go/message.go` in the Anthropic Go SDK. The SDK offers no `ThinkingConfigParamOfAdaptive` helper to combine them. Write the union as a struct literal instead, and give its `OfAdaptive` field the address of a `ThinkingConfigAdaptiveParam` value.

```go
adaptive := anthropic.ThinkingConfigAdaptiveParam{Display: anthropic.ThinkingConfigAdaptiveDisplaySummarized}
thinking := anthropic.ThinkingConfigParamUnion{OfAdaptive: &adaptive}
```